A concert ticketing service prototyped a meaning-based event finder with a few hundred listings, and it felt instant. The launch plan covers millions of fans typing queries at once, and the engineer worries that each lookup will lag before Claude even starts writing its answer.

The lookup step uses text embeddings, vectors of numbers that let software measure semantic similarity. Since Anthropic has no embedding model, Claude Platform developers select an outside provider, and inference performance is one of the factors to weigh. It covers embedding lookup speed and end-to-end latency, and it is particularly important for large-scale production deployments like this one.

The engineer should measure both numbers for every vendor under consideration. With Voyage AI by MongoDB, `voyage-4-lite` is the text embedding model optimized for latency and cost, called through `embed()`, while `voyage-4` balances quality and efficiency.